# Feature lookup: what EFS does and does not reach on Claude Platform

Enterprise Frontier Safeguards (EFS) is a beta that provides Zero Data Retention (ZDR) to eligible organizations. Its coverage is defined by the kind of data involved, so each feature in an EFS workspace has its own entry.

**Messages API requests.** Covered for all models. Anthropic doesn't retain the prompts or the responses.

**Code execution containers.** Not covered. The feature stores this data for its own use, and that remains true when the container is used within a Messages API request.

**Files API uploads.** Not covered, for the same reason. Using an upload within a Messages API request does not bring the upload under EFS.

**Claude Managed Agents sessions.** Partly supported, since only some EFS workspaces can run them. Sessions are not eligible for ZDR. Anthropic stores each session's data, prompts and responses included, and EFS doesn't cover it.

**Batch API.** Partly supported, since some organizations can't use it in an EFS workspace. Where it is available, two limits apply:

1. A batch is not eligible for ZDR. Its prompts and responses are stored by Anthropic, outside the organization's bucket, for up to 29 days.
2. The organization's team can't review batch requests. Batches have no Transcript, which is the readable copy of a prompt and response.

The Batch API entry comes with an alternative. Whether the organization is unable to use batches in its EFS workspace or wants to avoid these two limits, it can send each request on its own through the Messages API.